Every `anthropic_access` activity extends the standard Activity fields of the Compliance API Activity Feed with fields specific to Access Transparency, the feature that records Anthropic employees viewing an organization's covered content. The added fields answer five questions. `actor` and `accessor_department` say who accessed the content, `reason_code` says why, and `accessed_at` says when. `resource_details` describes what was accessed, while the organization and workspace IDs say where it belongs. The activity's `type` value is the string `"anthropic_access"`.